Dede is coding a status badge for a real-estate app that has Claude write listing descriptions in bulk. His draft switch statement covers "queued", "running", "failed" and "done", names he made up, and none of them ever match.

The field he needs is `processing_status` on the batch object of the beta Message Batches API on Claude Platform, returned by `POST /v1/messages/batches`. It takes exactly one of three values:

- `"in_progress"`
- `"canceling"`
- `"ended"`

No queued value exists in that list, and a batch begins processing immediately once it is created. No failed value exists either: outcomes such as errored or expired belong to individual requests and are tallied in `request_counts`. Processing ends when every request has succeeded, errored, been canceled, or expired. Dede's badge needs three branches, spelled as above, with `"canceling"` written with a single "l".